**`compact_20260112` continues after `thread` is removed**

`compact_20260112` is the edit behind compaction at a token threshold, and a Claude Messages API message thread (beta header `message-threads-2026-08-12`) allows it in just one form. On such a thread, an async tool call may still be running at a `compaction` block. The next request then omits `thread`, still includes the `compact_20260112` edit, and sends the full conversation. Its order is the messages that came before the block, followed by the block itself.